**Submission detail page: editable fields of a Claude directory listing**

The submission detail page in the dashboard at claude.ai/directory/manage is where a connector author edits a published Claude directory listing for a remote MCP server. The listing metadata that can be changed directly is the tagline, description, categories, tool and prompt names, documentation and privacy policy links, support contact, and icon. Company details, meaning the company name and website, are editable there too. Edits are saved and then submitted for review, and they stay pending until a reviewer approves them.